An enablement manager at a marketing firm is preparing a quarterly slide on where employees create artifacts with Claude. She copied the product legend from her connector report, and the Office entry stays empty. She wonders whether the Office numbers are simply late.

They will not arrive, because the `/artifacts` endpoint of Claude's organization analytics API reports a narrower set. The `product` value names the product behind a row's activity, and on `/artifacts` only four occur: `chat`, `claude_code`, `cowork` and `chat_cowork_unified` (Chat and Cowork unified). These are the surfaces that create artifacts. The fifth canonical name, `office_agent`, does not appear there.

She should remove Office from the artifacts legend and keep it in the connector report. That report comes from Get Connector Usage (`GET /v1/organizations/analytics/connectors`, Claude Enterprise plan, `read:analytics` scope), where `office_agent` is a valid value.